**A new tool appears mid-conversation and the cache still hits**

Picture turn five of a cached Claude API conversation: Claude has just gained a tool that was absent from the prefix on turn one, yet the cached prefix remains valid. The explanation is that the tool was deferred with `defer_loading`, so it never formed part of the system-prompt prefix, and its definition entered the conversation history as a `tool_reference` block. The feature through which Claude finds deferred tools and loads them in this way is the tool search tool.